**Refusing an unapproved refund in a Claude tool function (Python)**

To keep Claude from paying an unapproved refund while async calls run on the Claude API, the tool's function returns `status: "failed"` when no approval is recorded. With an approval, it pays once, using the amount and payee in the application's record, and returns `status: "completed"`. Both returned fields go into the `tool_result` block for that call. The Python function `issue_refund` does this:

```python
approved_refunds: set[str] = set()  # written only by the approval system


def issue_refund(refund_id: str) -> dict[str, str]:
    if refund_id not in approved_refunds:
        return {
            "status": "failed",
            "content": f"Refund {refund_id} has no approval on record. Nothing was paid.",
        }
    # Payment code: pay once, with amount and payee from your own record.
    return {"status": "completed", "content": f"Refund {refund_id} is paid."}


outcome = issue_refund("refund_2abc3def")
print(f"{outcome['status']}: {outcome['content']}")
```